At a small law publisher, Marguerite is on the last screen of adding Claude to the company's Google sign-in. It asks her to match a field from the staff directory to a field in the app, and she doesn't know which to pair or what to type.

This is the Attribute mapping step of the Claude custom SAML app in the Google Admin console, used for Google Workspace single sign-on (SSO) on Claude Team plans, Enterprise plans, and Console organizations with a parent organization. She adds one mapping:

- Google Directory attribute: **Primary email**
- App attribute: **email**

Then she clicks "Finish." The mapping matters because the address Google sends in the app's email attribute decides which Claude account a person lands in when signing in with SSO. With this setting, that address is the person's primary Google email.